**Which stop reasons mean on-demand compaction wrote no summary?**

*Writing a switch statement. Full list, please.*

For on-demand compaction on the Claude API (beta `compact-2026-09-04`), a response without a summary is a 200 with empty `content`, and its `stop_reason` is whichever one the summarization call ended with. There are five values:

- `max_tokens`: the summary was cut off.
- `model_context_window_exceeded`: the summarization prompt had no room.
- `refusal`
- `tool_use`
- `end_turn`: the call produced no text.

None of these comes with a `compaction` block, the signed summary. Success has its own value, `stop_reason: "compaction"`, so your switch needs six cases in total. Watch `end_turn` in particular: on a compaction request it belongs in the no-summary branch, because it signals that no text was written.